**Should my backend include admin code for looking up and removing Claude Managed Agents sessions, or is there a lighter option?**

Usually you can skip that code. Listing sessions (the list is paginated), fetching one by ID, updating, archiving and deleting are ops and inspection calls, and they are typically made from a terminal instead of from application code. The `ant` CLI has commands for this:

```sh
ant beta:sessions list --transform '{id,title,status,created_at}' --format jsonl
ant beta:sessions retrieve --session-id "$SID"
ant beta:sessions archive  --session-id "$SID"
ant beta:sessions delete   --session-id "$SID"
```

Run the list command to find a session's `id`, put it in `SID`, and pass it with `--session-id`. Be careful with the last two commands. Archiving makes the session read-only irreversibly, and deleting permanently removes the session, event history, container and checkpoints.